A developer inherits a Model Context Protocol (MCP) server whose schemas were written for JSON Schema draft-07 without saying so. Some make one field depend on another, and some check array items by position. She has no time to rewrite them this sprint.

SEP-1613, created on 2025-10-06, made 2020-12 the default for unlabeled schemas and notes that such schemas may need migration. The draft-07 keyword `dependencies` gives way to `dependentSchemas` plus `dependentRequired`, and positional array validation moves to `prefixItems`. The suggested strategy has two steps. During the transition, she declares the old version explicitly in each affected schema:

```json
"$schema": "http://json-schema.org/draft-07/schema#"
```

Later she updates those schemas to the 2020-12 features. SEP-1613 is a Final record that omits subsequent protocol changes, so she confirms details in the current MCP specification and changelog.